**Q: We never call the filesystem from user input, only from Claude's memory tool requests. So there's nothing for us to secure, right?**

There is, and it falls to you. The Claude API memory tool is client-side: Claude only requests file operations, and your application runs every one of them against storage that you control. Safeguards around memory files are therefore the developer's responsibility.

Path validation is mandatory. A malicious path such as `/memories/../../secrets.env` can reach files outside `/memories`, so validate every path in every command. Resolve it to canonical form, confirm that it stays inside the memory directory, and watch for URL-encoded sequences such as `%2e%2e%2f`. In Python, `pathlib.Path.resolve()` and `relative_to()` help with this. Also cap how large files can grow, and periodically delete files that haven't been accessed in a long time.